**Prompt engineering for Claude's vision capabilities**

Prompt engineering for images uses the same techniques as prompt engineering for text. The Claude Academy course "Claude with Amazon Bedrock" calls this the most important thing to understand about Claude's vision capabilities. Three techniques are named: providing guidelines, laying out analysis steps, and including one-shot or multi-shot examples, meaning one or several worked examples in the prompt. Any of these can dramatically increase the accuracy of Claude's answers about an image.